"Where does this go?" asks a platform engineer at a bike-sharing operator, holding a newly issued credential for a Kubernetes installation job and about to paste it somewhere improvised.

A Helm install of a Claude Enterprise MCP tunnel reads its setup token from a Secret named `tunnel-setup`, under the key `setup-token`. If the existing Secret holds the wrong credential, first record which one it is. Then replace the Secret and paste the token at the prompt:

```bash
kubectl -n mcp-tunnel delete secret tunnel-setup --ignore-not-found
(
  printf 'Setup token: '; read -rs TOKEN; echo
  [ -n "$TOKEN" ] && printf %s "$TOKEN" |
    kubectl -n mcp-tunnel create secret generic tunnel-setup \
      --from-file=setup-token=/dev/stdin
)
```

Success prints `secret/tunnel-setup created`. An install with another name uses that name in place of `mcp-tunnel`. Docker Compose installs skip this step, since setup prompts for the token there. Research preview tunnels follow these commands only on release 3.0.0 or later.